An escape-room booking service runs Claude Sonnet 5.5 as its patch writer, and the owner asks whether making the model work a little less hard would be a painless saving.

The change in question lowers effort, the Claude Platform setting that trades intelligence for cost, from Claude Sonnet 5.5's default of `high` to `medium`. For repository coding, it was not painless. In runs on September 24, 2026, on Anthropic's internal agentic-coding benchmark, `medium` cost $0.16 USD per attempt, about 48% of the cost at `high`. The score fell to 62.7% from 77.8%, about 15 points. Both runs used one attempt per task and no second model.

Since more attempts fail at `medium`, the developer should compare cost per completed task. Running a sample of real booking-system tickets at both levels shows whether the cheaper attempts still pass their tests often enough.